**"Valid result" in Claude Code's Bash tool**

A valid result, for the purpose of Claude Code's Bash output limits, is a command that exits 0. Exit code 1 can also count as valid, but only for these commands: `grep`, `rg`, `egrep`, `fgrep`, `git grep`, `find`, `diff`, `git diff`, `test`, and `[`. The classification determines which inline limit applies, roughly 30,000 characters by default for a valid result and roughly 10,000 characters for a failure.